An "undo" feature that restores previously trimmed reasoning has a cost on the Claude API: any thinking block generated while the restored block was missing stops being valid. A filter that picks out one uninteresting block in the middle of the history also does damage, since every thinking block after it is invalidated. Each block's `signature` records the previous thinking block along with the conversation. Preserved thinking thus excludes two operations from allowed removal: cutting from the middle and putting a removed block back.